An unrecorded strip is a failure mode in harnesses that use Claude's preserved thinking. The harness, meaning the code that builds each request, gets a 400, removes thinking blocks to recover, and keeps no record of having done so. On the following turn the refused blocks are sent again and the request fails again, a cycle that repeats on every turn for the rest of the conversation. The strip has to be both deterministic and recorded.